**Client-side refusal fallback middleware: continuing partial output**

The client-side refusal fallback middleware (beta) in the Claude SDKs retries refused requests on listed fallback models. When a stream is refused after some output has arrived, and the refusal allows it, the middleware has the fallback model continue that partial output. The Claude API may reject this continuation form of the request. In that case, the middleware sends the retry one time without the continuation.